Choosing between the two ways Microsoft Foundry hosts Claude, a grant-writing tool's developer counts how many models each leaves open. Drafting sessions cache long proposals, and the tool's own retry logic should not pay write prices again when a refusal sends a request to another model.

Fallback credit, a beta on the Messages API, gives that saving through a token returned with the refusal and sent on the retry. Microsoft Foundry (hosted on Anthropic) lists ten models for it, and Microsoft Foundry (hosted on Azure) lists four: Claude Opus 5.5, Claude Opus 5, Claude Sonnet 5.6 and Claude Sonnet 5.5. The Azure-hosted list lacks Claude Fable 5.2, Claude Fable 5.1, Claude Fable 5, Claude Mythos 5.2, Claude Mythos 5.1 and Claude Opus 5.6.

A design that needs fallback credit with any of those six points to the Anthropic-hosted offering. Send `fallback-credit-2026-07-01` on the first request and the retry.